**Q: So far I've only used AI to get through reports and triage alerts. I assume that's about the level "Cyber at the Frontier, Level 1" expects?**

Your assumption is right. Anthropic aims its "Cyber at the Frontier, Level 1" workshop at two groups in terms of experience: people who are new to using AI for security work, and people who have only used it to read reports and sort alerts. You belong to the second group. The workshop's exercises go beyond those two tasks, with participants using Claude to build a systems inventory and draft a threat model, and walking through the Claude Security plugin.